**Where does my workspace ID go when pausing a Claude deployment on Google Cloud? I expected a header for it.**

On Google Cloud (Anthropic managed), both the project and the workspace ID go in the URL path. The Managed Agents (beta) pause route, `/v1/deployments/{deployment_id}/pause`, is appended after `invoke` on the `claude.googleapis.com` host:

```bash
curl https://claude.googleapis.com/v1/projects/$ANTHROPIC_GOOGLE_CLOUD_PROJECT/locations/global/workspaces/$ANTHROPIC_GOOGLE_CLOUD_WORKSPACE_ID/invoke/v1/deployments/$DEPLOYMENT_ID/pause \
    -X POST \
    -H 'Content-Length: 0' \
    -H 'anthropic-version: 2026-10-21' \
    -H 'anthropic-beta: managed-agents-2026-04-01' \
    -H "Authorization: Bearer $(gcloud auth application-default print-access-token)"
```

The location segment in this request is `global`. For authentication, the bearer token is the access token printed by `gcloud auth application-default print-access-token`. The POST has no body, which `Content-Length: 0` declares.